**Our Inference hooks server had a long outage, and at some point Anthropic's calls stopped arriving entirely. Did we break the integration?**

What you describe matches the circuit breaker. In Inference hooks for Claude Enterprise organizations, sustained failures attributable to your AI security server, the HTTPS service that returns allow or deny verdicts, trip that breaker. Anthropic then quits contacting the server, and your failure handling setting governs every request. That setting is your organization's choice between blocking requests and letting them proceed uninspected, so while the breaker is tripped all governed traffic gets whichever outcome you picked.

The state isn't necessarily permanent. When your server is returning verdicts again, the breaker can reset automatically.